**Questions and answers: connector status in privacy-legal setup**

These answers concern the cold-start-interview skill of the privacy-legal plugin, published in Anthropic's claude-for-legal repository. Connectors are MCP (Model Context Protocol) integrations.

**My connector is in `.mcp.json`. Why might it not show ✓?**
A listing in that file makes a connector "available," whereas only one that responds counts as "connected." Claude is instructed to show ✓ only after a simple MCP tool call, such as a list or search, returns successfully. The skill forbids a ✓ based on configuration, saying that confusing the two states destroys trust.

**What do ⚪ and ✗ mean?**
A ⚪ means configured but not verified, and you are asked to open your MCP settings to confirm. A ✗ means the integration was not found, and the report states the manual alternative and how to connect.

**How do I connect a missing service?**
The skill tells Claude to give directions. In its Box example, Claude Cowork users follow Settings → Connectors → Add → Box → sign in. Claude Code users add the Box MCP to their config or go through `/mcp`. The plugin works without the connector, but you paste documents yourself; connecting it makes document pulls automatic.

**I connected something after setup. What now?**
Re-run the check:

```
/privacy-legal:cold-start-interview --check-integrations
```

**Where are the results kept?**
They go into the practice profile, CLAUDE.md. After the opening questions about the user and connectors, the skill writes `## Who's using this` and `## Available integrations` immediately after `## Who we are`. In the same step it updates `## Outputs` so that the work-product header depends on the user's role.